`/eval-builder` scores describe the `/code-review` command in Claude Code. They don't measure the Code Review service, which comments on your pull requests on GitHub. That service runs its own review, so its results can differ from what the eval reports. `/eval-builder` is in public beta, and its code review scores are Recall, for known bugs caught, and Noise, for comments on healthy pull requests.